Streamable HTTP is what the server behind the Microsoft Learn plugin in the Claude marketplace uses, and that server is a remote one. Anyone checking how the plugin's server is provided will find these two details in its listing, which calls it by its full name, the Microsoft Learn MCP Server, and describes it as "a remote MCP server that uses streamable http."